While tidying a crowded row of editor tabs, Oren closes the one holding his conversation with Claude about a database migration. He wants it back immediately.

The Claude Code VS Code extension has a Reopen Closed Session command that reopens the Claude session tab you last closed. Its shortcut is `Cmd+Shift+T` on Mac and `Ctrl+Shift+T` on Windows and Linux. Oren presses it right after his mistake, and the migration conversation returns.

The order of closing matters. If the last tab you closed was a file, the shortcut reopens that file instead of a session. Had Oren closed the conversation and then a SQL script, pressing the shortcut would have brought back the script.